Java code that sends a user message to a Claude Managed Agents session uses two SDK classes: one builds the message event and the other wraps it for the beta send call. They are `BetaManagedAgentsUserMessageEventParams` and `EventSendParams`. Since user messages reach a session as events, both imports come from the session events package, `com.anthropic.models.beta.sessions.events`.

```java
import com.anthropic.models.beta.sessions.events.EventSendParams;
import com.anthropic.models.beta.sessions.events.BetaManagedAgentsUserMessageEventParams;

var params = EventSendParams.builder()
    .addEvent(BetaManagedAgentsUserMessageEventParams.builder()
        .addTextContent("Review the auth module")
        .build())
    .build();
```